**Q: I'm new to the Claude API. When I use one of Anthropic's built-in tools, who actually runs it, me or Anthropic?**

It depends on the tool, because Anthropic provides two kinds. Server tools, such as web search, web fetch and code execution, run on Anthropic's infrastructure. Client tools, such as bash, memory and the text editor, have a schema that Anthropic defines, but your application handles execution.

You declare both kinds in the same place: the `tools` array of your request. Tools that you define yourself go in that array too, so a single request can list a server tool, an Anthropic-defined client tool and your own user-defined tools side by side.